**Q: In Thariq Shihipar's prompt for pitching finished work, the spec comes first so reviewers get the background, right?**

A: The demo GIF comes first. His example prompt for pitches and explainers, from the Anthropic article "A field guide to Claude Fable 5: Finding your unknowns" (July 6, 2026), reads:

"Package the prototype, the spec, and the implementation notes into a single doc I can drop in Slack to get buy-in. Lead with the demo GIF."

The spec is included as one of three ingredients, alongside the prototype and the implementation notes, which are the record of decisions Claude made while building. Claude combines them into one document meant for sharing in Slack to win buy-in.